`BetaManagedAgentsDeploymentPausedReason` explains why a Managed Agents deployment is paused, in the beta Deployments API of the Claude API. It is non-null exactly when the deployment's `status` is `paused`. The type is a union of two variants, a manual reason and an error reason:

```text
BetaManagedAgentsDeploymentPausedReason = BetaManagedAgentsManualDeploymentPausedReason or BetaManagedAgentsErrorDeploymentPausedReason
```